Hannah inherited a well-tested Python tool loop for a logistics company's dispatch assistant. She wants live progress messages, but she fears that receiving Claude's reply in fragments means rebuilding everything that handles the reply afterwards.

The Messages API's Python SDK avoids that rewrite. After she replaces `client.messages.create(...)` with `client.messages.stream(...)`, the response arrives as a series of events that can drive a progress message. When the stream ends, one call gives her the finished response:

```python
response = stream.get_final_message()
```

Here `stream` is the stream from her `client.messages.stream(...)` request. The returned value is the same kind of object that `client.messages.create(...)` returns, so the rest of her tool loop stays as it was. Only the part that sends the request changes.